**I installed Claude Desktop on Linux from a standalone .deb, so I assume I'm stuck downloading every new version by hand. Right?**

Not with a default install. The `.deb` for the Claude desktop app on Linux (beta) installs Anthropic's signing key at `/usr/share/keyrings/claude-desktop-archive-keyring.asc`, and it also registers Anthropic's apt repository on your system. With the repository registered, future versions of Claude Desktop arrive with your regular package updates, as they do after an install from the repository.

The exception is an install where you turned registration off with the `CLAUDE_DESKTOP_ADD_REPO` setting. In that case the package doesn't register the repository, and apt doesn't deliver new versions until you register it.